### `client.beta.sessions.events`: three methods

The `client.beta.sessions.events` namespace in the Anthropic Python SDK is where code works with the events of a Claude Managed Agents session. Its `.send(...)` method posts events that originate with the client, such as tool results and confirmations. Its `.list(...)` method fetches events, which suits polling. Its `.stream(...)` method opens a live event stream and is used as a context manager.

```python
client.beta.sessions.events.send(
    session_id=session.id,
    events=[{"type": "user.message", "content": [{"type": "text", "text": "..."}]}],
)

events = client.beta.sessions.events.list(session_id=session.id)

with client.beta.sessions.events.stream(session_id=session.id) as stream:
    for event in stream:
        ...
```